**`max_tokens=32000` for a full deck narration**

`max_tokens=32000` is the output budget that the Claude Cookbook gives the call in which `claude-sonnet-5-5` narrates a 27-page slide deck. The recipe's general helper function uses 8192, which is too small because the full narration runs well past 20K output tokens. The call also streams its response, since the Anthropic Python SDK requires streaming for requests this long, and it may take a few minutes. Below, `messages` holds the PDF and the narration prompt.

```python
from anthropic import Anthropic

client = Anthropic()

with client.messages.stream(model="claude-sonnet-5-5", max_tokens=32000, messages=messages) as stream:
    narration_response = stream.get_final_message()
```